Joining an older project, Wei notices that typing `/deploy` in Claude Code runs a saved prompt, and he traces it to a single Markdown file. He wants to add something similar for database seeding, but his version needs a script and a reference document to go with it.

What he found is a single-file command. The `.claude/commands/` directory holds these: a prompt saved as `.claude/commands/deploy.md` runs as `/deploy`. A command is invoked with `/command-name` or when Claude matches the task to it.

For a new command, the recommended route is a skill, a folder in `.claude/skills/` containing a `SKILL.md` file. A skill can bundle reference docs, templates or scripts alongside the prompt, which suits the seeding task. Wei leaves the existing `/deploy` file in place and builds the new one as a skill.